**We need to produce spreadsheets and PDFs on the server, with nobody opening an editor. Is there anything in the ONLYOFFICE Developer Tools plugin for Claude that explains how?**

Look at the `web-builder` skill. It gives guidance for calling the ONLYOFFICE Docs Document Builder API, for v8.2.0+. That API generates files server side, and the output types include documents, spreadsheets, presentations and PDFs, so both of your cases are covered. The input is a builder script, a `.js` file. Your code POSTs the URL of that script, and the Document Builder API generates the file from it. The skill is listed among those included in ONLYOFFICE Developer Tools in the Claude marketplace.